System fonts are chosen for fast loading, and accent colors are used for data against clean whites and grays. Cards carry subtle shadows, and print-friendly styles are included. Beneath that styling lies semantic HTML5, arranged responsively with CSS Grid or Flexbox, holding KPI cards, containers for charts, a table whose headers sort, and filter controls such as dropdowns, date pickers and toggles. All of it sits in the one HTML file that Anthropic's `/build-dashboard` skill, in the Data Analyst plugin, produces.